Reduced context in contextual retrieval is the subset of a large document that you give Claude when asking it to situate a target chunk. Claude Academy's "Claude with Amazon Bedrock" course lists two ingredients. One is a few chunks from the start of the document, which often contain summaries or abstracts. The other is the chunks immediately preceding the target, which provide local context. In a nine-chunk document, for example, chunk 9 can be contextualized with only chunks 1 to 3 plus chunks 7 and 8.